**Security practices for the Rust MCP client**

The security best practices for the Rust client in the Model Context Protocol (MCP) "Build an MCP client" tutorial cover keys, tool output and servers. API keys such as `ANTHROPIC_API_KEY` are stored securely in `.env` or in the environment. Structured tool results are validated against the output schemas the tools declare. Connections are made only to trusted servers and trusted executable commands.